After blocking a file-storage connector for the interns' role, a publishing house's admin found that one intern could still use it in Claude. That intern also belonged to the editorial group, whose role grants the same connector.

In Claude Enterprise custom roles, connector permissions are additive across roles, and the most permissive grant applies. Setting a connector to "Blocked" in one role has no effect on a member who also holds another role that grants it. The Connectors tab, under Organization settings > Roles, flags these conflicts: a connector row shows a warning when other roles grant the same connector at a different level, and the warning names those roles and links to them. The admin follows the link to the editorial role to review its grant. Opening a linked role with unsaved edits prompts a request to discard them first, so saving beforehand keeps the changes.